**Enforcing hidden-value settings in the Admin Console**

The Admin Console in Claude for Government gained a new enforcement option in release 2026.09.16.1. The option covers settings whose values are hidden after saving, and it lets an admin enforce those settings from the Admin Console. Telemetry headers is one example of a setting in this category.